**What number should I put in `dispatcher.retentionDays`? Our users sometimes leave a Claude Managed Agents session waiting for days.**

Choose more days than a session's longest wait for a message plus your longest outage. In a self-hosted Kubernetes install, this `cma-values.yaml` setting lets the dispatcher delete the volume of an unarchived session whose sandbox has been stopped that many days. The session's next sandbox then starts without its `/workspace` files, apart from new clones of its repositories. The default, `0`, turns this off.

```yaml
dispatcher:
  retentionDays: 14
```

Days stopped before you set the value count, so deletion can begin within about 5 minutes of applying it. The dispatcher can also keep a volume longer, so archive any session whose files must go.